**Q: I dropped `thread` because an async call was running when compaction hit. Can I go back to a message thread as soon as that call finishes?**

Not just because it finished. This concerns message threads, the Messages API beta, in conversations that send the `compact_20260112` edit in the one form a thread allows. After you leave the thread over a call still running at a `compaction` block, keep sending requests without `thread` until a later `compaction` block meets two conditions: it has a summary, and no async tool call is running at it. At that point, start the next thread with `"thread": {"type": "create"}` from that block alone, without the messages that came before it.